The Plugins API for Claude Enterprise organizations returned `content_scan.reason` in two spellings as of December 14, 2026, depending on the request's headers. Without the `ce-plugins-2026-09-01` beta header, values used underscores, such as `credential_exposure`. SDK and `ant` CLI releases that send the header got hyphens, such as `credential-exposure`. Check any code that compares these values before you upgrade.